**Q: The mode selector in my Claude Code VS Code panel has no Bypass permissions option. Where is it?**

It's absent by default. The Claude Code VS Code extension adds Bypass permissions to the mode selector when you turn on `claudeCode.allowDangerouslySkipPermissions`, whose default is `false`. Search VS Code's settings for that name to enable it.

Use this setting only in sandboxes with no internet access. The same switch is also a prerequisite elsewhere: if you want new conversations to begin in bypass mode by setting `claudeCode.initialPermissionMode` to `bypassPermissions`, that value needs `claudeCode.allowDangerouslySkipPermissions` to be on.